Players of a complicated board game settle rules disputes by asking a chat assistant, and a wrong ruling can sour a whole evening. Its developer proposes running each question through three solvers, taking a vote, and then calling a model once more from the client to audit the winner.

On Claude Managed Agents (beta), an agent that answers questions one at a time should work out each answer itself. That rules out a roster of extra solvers, checkers, voters or auditors redoing or grading the same answer. It also rules out a client-side second pass, whether a re-check loop, another session or another model call, that checks the answer, votes on it or asks for another.

The rule holds however strongly accuracy is stressed, because each extra pass multiplies the cost of every answer. If the user explicitly asks for a checker, build it and state what it adds to each answer's cost.